Support tickets at a furniture retailer stay open for days. The chat backend saves each message as ORM objects and rebuilds the request from them when a customer returns. Live chats on Claude Opus 5.5 work fine, while resumed ones lose their reasoning, especially after a deploy.

Preserved thinking on the Claude API explains the pattern. On Claude Opus 5.5, a replayed `thinking` block must match the `system` prompt, `tools` and messages that produced it. A lossy round trip through database objects can alter those messages.

Two questions guide the code review. First, does the replay rebuild messages from the database or ORM objects rather than from the stored wire JSON, meaning the JSON actually exchanged with the API? Second, does a restart, a resume, a deploy or a new template version re-render the system prompt or the opening message? Either path can change already-sent content and invalidate the blocks after it.